**Two clinical trial tools that Medidata users can add to Claude**

Medidata users who want to look up product documentation or rank clinical trial sites from Claude have two tools for those jobs. Documentation questions go to Platform Help, and site ranking for Intelligent Trials customers is handled by Predictive Site Ranking. Both come in one package, which the Claude marketplace describes as clinical trial software and site ranking tools: Medidata's MCP Connector for Claude.